**Is skipping the reasoning step just a free speed boost? I'm tempted to switch it off for every Claude request we send.**

It isn't free. Turning off thinking makes Claude answer with no reasoning first. On short, routine tasks such as labeling a ticket, that saves both time and tokens. On tasks with several steps, quality drops, so a blanket change would hurt your harder requests.

Many models also don't allow it. Claude Sonnet 5.5 and Claude Haiku 5.5 can turn thinking off on the Messages API, while Claude Sonnet 5.6 always thinks. Begin by lowering effort instead, which is the better first step toward faster and cheaper responses.